**Real world prompting**

Real world prompting is the third course in Anthropic's GitHub repository anthropics/courses. It teaches how to incorporate prompting techniques into complex, real world prompts. A Google Vertex version of the course is kept on the repository's `vertex` branch, in the `real_world_prompting` directory, and the README links to it here:

https://github.com/anthropics/courses/tree/vertex/real_world_prompting